**Keeping the request visible when a diff opens**

To stop a diff from covering the request, Anthropic changed where diffs appear in VS Code. The threshold is a width of 800 px: in a local window at least that wide, where Claude is alone in a window of its own, a diff opens alongside the conversation. Claude Code 2.1.334 introduced this layout change for the VS Code extension.